**Q: How do I match an MCP tool's output to the call that produced it, and see whether it failed? I'm using Managed Agents sessions on Bedrock.**

Look at the `agent.mcp_tool_result` event, which the beta Managed Agents API on Amazon Bedrock uses for the result of running a tool from an MCP server. Its `mcp_tool_use_id` holds the id of the `agent.mcp_tool_use` event that it answers, so you join the two on that value. The boolean `is_error` says whether the execution ended in an error. The output itself is in `content`, an array that can hold text, image, document or search result blocks.

Allow for a null timestamp too: `processed_at` is null while the result is queued.

```http
GET /anthropic/v1/sessions/{session_id}/events?types[]=agent.mcp_tool_result
```